A grant writer drafts proposals in Google Docs and spends much of her day copying paragraphs into a chat window, asking Claude to tighten them, and pasting the results back. Her budget spreadsheet and pitch deck get the same treatment.

Claude for Google Workspace removes that loop. It is an extension that adds a Claude sidebar to Google Docs, Google Sheets, and Google Slides. Claude reads whichever file she has open and edits it directly, so drafting, analyzing, restructuring, and restyling all happen inside the file, with no copying back and forth.

Once it is installed from the Google Workspace Marketplace, she opens it from Extensions > Claude > "Open Claude." The extension is in beta for Pro, Max, Ultra, Team, and Enterprise plans, and her Google account must be allowed to install Marketplace apps.